A sales operations manager spends her day in Gmail, Outreach, and Docusign. She wants Claude to help with work that spans them, but she has no intention of giving up any of these tools.

Connectors in Cowork are meant for this. Anthropic says Cowork handles complex tasks best when connected to the tools people already use, and that connectors bring Claude closer to where work lives. In Anthropic's words, they help people "move faster across tools, not replace the expertise or software you rely on."

On February 24, 2026, Anthropic announced new connectors from enterprise software providers, including Google Workspace (Calendar, Drive, Gmail), Docusign, Apollo, Clay, Outreach, Similarweb, MSCI, LegalZoom, FactSet, WordPress, and Harvey. All three of the manager's tools are on that list, with Gmail covered under Google Workspace.